Before a platform can check and mark its first customer for Enterprise Frontier Safeguards (EFS) in the standard flow, it needs a credential with at least the Developer role for onboarding calls, taken from the organization that carries customer traffic. It also needs the matching script with its instructions, which come from the Anthropic account team, the latest version of Anthropic's eligibility list, and an organization that is set up to offer EFS. Together these four items are the EFS onboarding prerequisites.